libQt5Core, libQt5Gui, libQt5Network, libQt5Qml and libQt5Quick are the five Qt5 libraries that need unversioned symlinks when a Zoom Video SDK for Linux app uses the bundled Qt. According to the Zoom plugin's Video SDK Linux guide, each link drops the `.5` suffix and is created in `lib/zoom_video_sdk`:

```bash
cd lib/zoom_video_sdk
ln -sf libQt5Core.so.5 libQt5Core.so
ln -sf libQt5Gui.so.5 libQt5Gui.so
ln -sf libQt5Network.so.5 libQt5Network.so
ln -sf libQt5Qml.so.5 libQt5Qml.so
ln -sf libQt5Quick.so.5 libQt5Quick.so
```